**Q: I'm new to Claude and saw something called Jam in the Claude Marketplace. What is it for, and how do I get it?**

Jam is a listing in the Claude Marketplace, found at claude.com/marketplace/plugins/jam. Its stated purpose fits in one line: "Record screen and collect automatic context for issues." In other words, Jam covers two things, capturing a recording of the screen and gathering the context around an issue automatically.

To get it, use the "Add to Claude" button on the Jam listing, which opens in a new tab. The listing also describes Jam's MCP, the piece that passes Jam recordings on to developer tools, Claude among them.